`ZoomMtg.join()` and `client.join()` differ in the Zoom plugin's Embed Meetings examples for the Zoom Meeting SDK. The first belongs to Client View (the full-page mode), spells its password field `passWord` with a capital W, and reports results through `success` and `error` callbacks. The second belongs to Component View (embedded in a DOM element), uses lowercase `password`, and is called with `await`.

```javascript
ZoomMtg.join({
  sdkKey: SDK_KEY,
  signature: signature,
  meetingNumber: '123456789',
  passWord: 'password',
  userName: 'John Doe',
  userEmail: 'john@example.com',
  success: (res) => {
    console.log('Joined meeting', res);
  },
  error: (err) => {
    console.error('Join error', err);
  }
});
```